**Getting Fable into the SDK's model types**

Amara maintains an internal model picker for her team's agent, written with the Claude Agent SDK for TypeScript. A colleague asked for Claude Fable 5, but the installed SDK's types do not list it, so she typed the name into a constants file of her own and was unsure of the spelling.

Version 0.3.170 added the `claude-fable-5` model and the `fable` alias to the SDK model types. `claude-fable-5` is the model name, and `fable` is the short alias added with it.

Amara upgrades to version 0.3.170 or later, finds both values in the SDK's model types, and checks her constants against them. Her picker can then offer `claude-fable-5` by its full name or use `fable`.